Nobody at a recycling-pickup startup wants to run organization changes from a laptop anymore, so an engineer tries to have the pipeline grant itself the rights to manage workspaces and service accounts.

For organization resources on the Claude API, a pipeline running the beta Anthropic Terraform provider (`anthropics/anthropic`) needs a Workload Identity Federation rule with two properties. The rule has the `org:admin` scope, and it targets a service account whose `organization_role` is `admin`.

A rule with that scope can be created only in the Claude Console. Although the provider has an `anthropic_federation_rule` type, the pipeline can't use it to bootstrap this rule, so someone makes it in the Console first. The pipeline then uses a federation profile, selected with `ANTHROPIC_PROFILE`, to plan and apply the organization resources.